A DAO treasurer moved tokens from one of the organization's wallets to another and asks Claude to adjust how their original cost follows that one transfer. He would also like to change how the computation caches its work.

According to the tres-cost-basis skill in the TRES Finance plugin for Claude Code, both are out of reach. The carry-over of cost basis between wallets in internal transfers is automatic and not configurable per transaction via the API.

The calculation engine, CostBasisCalculator and CostBasisManager, runs server-side. The skill can trigger it and read its results, but it cannot control the internal calculation flow, caching, or S3 queue persistence.

The skill tells Claude to direct him to the TRES Finance dashboard or to suggest exporting the relevant cost basis report for offline analysis.